**We're out of purchased seats in Claude Enterprise and a new hire starts Monday. If I drop an inactive contractor via the Admin API, is that seat reusable?**

Yes. `DELETE /v1/organizations/users/{user_id}` removes the member from your Claude Enterprise organization and returns any purchased seat they occupied to the organization's pool. The Enterprise Admin API key needs the `write:members` scope.

Two exceptions could block you. A member who holds an administrative role (`owner`, `membership_admin` or `primary_owner`) can't be removed through this endpoint. And if your identity provider manages membership through SCIM, removals return 400, so the contractor has to be removed in the identity provider instead.